**Loading a plugin you're developing from its own folder**

While building a Claude Code plugin, you can load it straight from its source. Identify the plugin root first, which is the folder holding `.claude-plugin/plugin.json` alongside component folders like `skills/`. Give that folder to the `--plugin-dir` flag when starting Claude Code, as in `claude --plugin-dir ./my-marketplace/plugins/my-plugin`. The components then show up in the plugin's details pane on the **Installed** tab of `/plugin`.